# Briefing: Broker and Foreign Flow Data in Invezgo

**Subject.** Invezgo is a connector for Claude that supplies data from the Indonesia Stock Exchange (IDX). This briefing covers the parts of it that follow buying and selling by brokers and by foreign participants.

**Broker data.** The Invezgo listing in the Claude marketplace names five broker features:

- broker summary, for which it gives the term *bandarmologi*
- broker accumulation and distribution
- broker inventory
- broker stalker
- money-flow Sankey diagrams

One of the listing's example prompts belongs to this group: "Which brokers accumulated TLKM over the last month?" It names a stock, asks about accumulation and sets a period.

**Foreign flow and market movement.** Foreign flow appears in the listing as net buy/sell *asing*, the Indonesian word for foreign. The matching example prompt is "Show foreign net buy for BBCA this week". In the same group are top gainers and losers, top accumulation, momentum and sector rotation.

**Tool names.** Several of the connector's listed tools have "broker" in the name: `broker-stalker`, `broker-stalker-list`, `candle-brokers` and `inventory-broker`. Other listed tools include `intraday-inventory`, `flow-of-funds` and `footprint`. The listing gives these tools by name without describing each one.

**How users reach the data.** Both example prompts above are ordinary sentences rather than tool names. The listing says that users ask in plain English or Bahasa Indonesia and receive answers backed by real market data.